One screen is the size limit for a product dashboard: when a reader has to scroll, there are too many metrics and some should be cut. A current value displayed alone, lacking a previous period or a target beside it, is also a design fault, and so is a dashboard whose metrics have gone months with no update or review. These three faults appear among the dashboard anti-patterns in the metrics-review skill, part of Anthropic's product-management plugin.